Dismissing a session stops risk detection email about it on a self-hosted Claude Managed Agents server unless a later review flags the session again. Another group of sessions never generates email. Say Monday's daily check finds a high-risk session and email is configured on Wednesday: no message about that session follows, because the check found it while the server had no `mail` settings.